check-automation-results is a skill in the Workflow Builder for GoHighLevel plugin, which is listed in the Claude marketplace. It shows how a GoHighLevel workflow performs by reporting how many people entered it, finished it, replied or left. The skill also identifies which steps fail and why. The listing suggests it for questions such as how many people a workflow reached.